Seeing which guardrail rules are active, switching rules on or off, and getting help are three tasks that each have their own command in Hookify, a Claude marketplace plugin. For a view of the active rules, the user runs `/hookify:list`. Enabling or disabling rules interactively is done with `/hookify:configure`. Help with the plugin itself comes from the included `/help` command.